**Claude asked for a web search and my own shell tool together, and the search didn't run. I thought server tools always run before the response comes back?**

There is an exception. Claude can call a server tool, such as web search, and a client tool, one that your code runs, in the same group of parallel tool calls. The Claude Messages API then returns `stop_reason: "tool_use"` without running the server tool, so that you can run the client tools first.

A mixed response looks like this:

```json
{
  "stop_reason": "tool_use",
  "content": [
    {
      "type": "server_tool_use",
      "id": "srvtoolu_01HxbWnMRmbWyMfUtJKC45rA",
      "name": "web_search",
      "input": { "query": "example article" }
    },
    {
      "type": "tool_use",
      "id": "toolu_01PjgRJLbXrXEMZwDNYLnBqk",
      "name": "run_command",
      "input": { "command": "uname -a" }
    }
  ]
}
```

Run `run_command` and send its result. The API runs the waiting search once it receives your follow-up request.